# Four questions about keeping a Claude API prompt cache healthy

**Automatic caching is on. When is an explicit breakpoint worth adding?**
Prompt caching is the remedy when every call bills the same system prompt and tools again, and automatic caching is the first thing to try. An explicit breakpoint, which marks the end of the static prefix, is added in two situations: many independent conversations share that prefix, or the layers of the prefix change at different rates. Dynamic content placed above the breakpoint defeats the cache, so it belongs in the user turn.

**Calls arrive ten minutes apart. What changes?**
Once gaps run past five minutes, choose the 1-hour TTL (time to live) or a keep-alive. The longer TTL has a limit of its own: it does not reach calls that are hours apart.

**Cache reads look good, but a batch run shows misses. Is something broken?**
No. Misses that come from concurrent batch requests are not cache breakers. A cache that already reads well should be left as it is.

**Does trimming conversation history interfere with the cache?**
Yes. When bulky results accumulate over a long agent loop, the options are server-side context editing, server-side compaction, or a client-side prune at natural boundaries. Each edit breaks the cache from the edited point onward, and none of them is worthwhile if the loop is short or the cleared content is still needed. The client-side option carries a second cost. On models that run the preserved-thinking check, editing earlier turns on the client also invalidates later thinking, so a client-side prune has to be gated on whether the model runs that check.